**Q: Quick check on "days of cover" in the StockPilot weekly report: it's just current stock divided by recent average daily sales, yes?**

Yes. Anthropic's StockPilot weekly-report skill, in the anthropics/cwc-workshops repository, gives the formula as:

```
on_hand / avg_daily_sales
```

"Recent" has an exact meaning here: average daily sales is taken from the last 14 days of `/mnt/user/data/sales_history.csv`. As an illustration, a SKU with 30 units on hand that averaged 5 sales a day over those 14 days would have 6 days of cover.